Meeting Bots is the `zoom-general` skill's name for bots that join Zoom meetings for AI, transcription or recording. `zoom-general` is the cross-product reference skill of the partner-built Zoom plugin in Anthropic's knowledge-work-plugins repository, and it lists two skills as needed for this use case: `meeting-sdk/linux` and `zoom-rest-api`. A third skill, `zoom-webhooks`, is marked optional.